# Lecture notes: a ledger with signed receipts

Picture a clerk who writes in a ledger, never erases, and after each addition hands out a signed receipt summarizing every line so far. A visitor who keeps a receipt can return later and demand proof that the ledger still holds those lines, unchanged and in order. This is the transparency log technique. Certificate Transparency and the Go module checksum database rest on it, and Anthropic applies it (in beta) to Access Transparency events on Claude Platform.

**The lines are leaves.** A leaf is an event's documented fields serialized deterministically. The order of operations is fixed: an event becomes eligible for the Activity Feed, it is appended to the organization's log, and only then does the feed serve it.

**The receipts are checkpoints.** Anthropic issues one each time the log grows. It is a short text document that gives the log's origin (its identifying string), its current size, and a Merkle tree root hash that commits to all leaves. One or more of the log's signing keys sign it.

**The receipt must be kept.** The guarantee has a condition: removal or rewriting of an entry cannot escape a verifier who retained a checkpoint covering that entry.

**The receipt says nothing about what the clerk saw.** A ledger can be intact and still lack a line that was never written. Likewise, the Access Transparency log proves that committed content has not changed since commitment. It offers no proof that each access was recorded or that an event describes its access accurately. It also leaves the scope of Access Transparency and the arrival time of events as they are.